The dashboard that Ingrid built for her team logs every tool call an agent makes, yet it shows zero requests to the stronger model, even though the agent's replies mention feedback it received.

Her filter is looking at the wrong event. In Claude Managed Agents (beta header `managed-agents-2026-04-01`), a consultation with the advisor, the more capable model in the agent's `multiagent` roster, is not an `agent.tool_use` event. It appears on the primary event stream as a thread lifecycle for `anthropic.advisor`, in this order:

```
session.thread_created            agent_name: anthropic.advisor
session.thread_status_running     agent_name: anthropic.advisor
agent.thread_message_received     from_agent_name: anthropic.advisor, content: [{type: "text", ...}]
session.thread_status_idle        agent_name: anthropic.advisor
session.thread_status_terminated  agent_name: anthropic.advisor
```

The advice itself travels in the `content` of `agent.thread_message_received`, which identifies the sender with `from_agent_name`. The four `session.thread_*` events use `agent_name`. Ingrid adds these five event types to her dashboard, filtered on `anthropic.advisor`.